# Tool calls and their results in Managed Agents on Amazon Bedrock

The event history of a Managed Agents session on Amazon Bedrock (beta) records the agent's replies as `agent.message` events and its tool calls as one of three types. A built-in agent tool produces `agent.tool_use`, a tool supplied by an MCP server produces `agent.mcp_tool_use`, and a custom tool produces `agent.custom_tool_use`.

MCP calls pair simply. The outcome is an `agent.mcp_tool_result`, whose `mcp_tool_use_id` names the `agent.mcp_tool_use` event that it answers. The result carries `content` made of text, image, document or search result blocks, an `is_error` flag, and a `processed_at` that stays null while the result is queued.

Built-in calls can end in either of two event types, and a client has to handle both. When the service runs or ends the call itself, the result is an `agent.tool_result`. A memory tool call is one such case, and so is a built-in call that was interrupted or denied. This event has `content`, `is_error` and `tool_use_id`, the id of the originating `agent.tool_use`. A call that goes to the sandbox normally receives a `user.tool_result` instead, including when the sandbox does not start or stops answering. On Amazon Bedrock, clients cannot send either of these two events.

The `user.` prefix needs some care. The List Events (Amazon Bedrock) reference describes the `BetaManagedAgentsUserToolResultEvent` object as an event through which a client supplies the result of an agent-toolset tool execution, valid only on `self_hosted` environments, where the client rather than the server executes sandbox-routed tools. The Bedrock `agent.tool_result` description states that clients cannot send `user.tool_result`, so a Bedrock client should read these events and not write them.